An in-house lawyer at a logistics firm asks for a policy fix but mentions only the problem, without attaching the policy or the regulation. He wonders why Claude replies with questions instead of a draft.

The policy-redraft skill in the `regulatory-legal` plugin (Anthropic's anthropics/claude-for-legal repository) tells Claude to begin by loading this file, which holds the policy library index and the practice profile:

```
~/.claude/plugins/config/claude-for-legal/regulatory-legal/CLAUDE.md
```

Claude is then to gather three required inputs: the gap, taken from `/regulatory-legal:gaps` output or described directly; the current approved policy text; and the rule text. The skill's instruction for a missing input is "ask — don't infer." Since the lawyer gave only the gap, Claude asks for the policy text and the rule text before drafting anything.